**Why is my callback getting a tool called "SandboxNetworkAccess"?**

*I log every request that reaches my `canUseTool` callback in the Claude Agent SDK. Alongside `Bash` and `Write`, I saw this unfamiliar name. What is it asking for, and what do I show the user?*

The tool name `"SandboxNetworkAccess"` means that a sandboxed command needs network access. To find out which host the command needs, read the `host` field from the callback's input argument. In TypeScript:

```typescript
canUseTool: async (toolName, input) => {
  if (toolName === "SandboxNetworkAccess") {
    console.log(`Host: ${input.host}`);
  }
  // Prompt the user here, then return allow or deny
  return { behavior: "deny", message: "User declined" };
}
```

Showing the host lets the user see where the command wants to connect before deciding.